**If a user profile has both a restriction and a ban open at once, which one shows up in `enforcement_status`?**

You'll see `banned`. On Claude Platform, `enforcement_status` condenses a profile's open enforcement actions (restrictions and bans placed by Anthropic) into one of these values:

- `banned`: a ban is open.
- `restricted`: one or more actions are open, with no ban among them.
- `unrestricted`: the profile shows no open action.

Since `restricted` requires that none of the open actions be a ban, the mixed case resolves to `banned`. Don't read `unrestricted` as a guarantee of service, though. Anthropic can still refuse a request carrying that profile's ID for a reason that the enforcement fields don't reveal.